An error from the `Agent` tool in a deeply nested Claude Code fork, or a missing `Agent` tool in an ordinary nested subagent, can have the same cause. A fork (a subagent that inherits its tool list and doesn't start with a fresh context) keeps `Agent` listed at the deepest permitted layer, yet the call fails and no new subagent appears. Any other subagent at that layer isn't given the tool, so it does the job alone and sends back one summary. Both behaviors enforce Claude Code's nesting depth limit.